After reading her finished lesson package, a high school history teacher asks Claude to shorten one discussion question. She worries that the change will land on the handout while her own plan keeps the old wording.

The `k12-lesson-plan-creation` skill, part of Anthropic's anthropics/k12-teacher-skills repository, gives Claude a rule for this. Every document in the package is made from `lesson.json`, the file that fixes the lesson's content, and Claude is told never to re-type lesson content into a document from memory. Any later content change goes into `lesson.json` first, as `SKILL.md` step 5d describes. Under that rule, her shortened question is edited in the file before any document is changed, so the file remains the baseline from which the plan and the handout are both made.